**Running an action and learning the outcome**

To run one of the agent's one-click actions in the Claude Agent SDK email-agent demo, a client only has to identify it. The WebSocket request carries an `instanceId` and a `sessionId` and no parameters, since an action instance already has its parameters filled in. The Actions Specification (v2) names this request `execute_action`. The outcome comes back from the server as an `ActionResult`, tagged with an `instanceId` and `sessionId`, in a message typed `action_result`.

```typescript
{ type: "execute_action", instanceId: string, sessionId: string }
{ type: "action_result", instanceId: string, result: ActionResult, sessionId: string }
```